**One-click order completion on Carrefour.fr**

One click on the Carrefour.fr website is what it takes to finalize a grocery order, according to a French-language listing in the Claude marketplace. The shopper first asks Claude to turn an idea into a cart, and the order itself is then finalized on that site. The listing making this claim, which it labels "Zéro stress", is the one for the Carrefour plugin.